Ana teaches a web development course and wants to show her students what a finished set of project notes for a coding assistant looks like, since a blank file intimidates them.

Anthropic's November 2025 guide to CLAUDE.md, the file that gives Claude Code project context, includes a sample written for a made-up API project. It is ordinary Markdown organized under these headings:

```markdown
# Project Context
## About This Project
## Key Directories
## Standards
## Common Commands
## Notes
```

In the sample, Project Context holds general instructions, including "prioritize readability over cleverness." About This Project names the frameworks, Key Directories lists folders with short descriptions, Standards covers type hints, testing and line length, Common Commands gives shell commands for the dev server and tests, and Notes holds leftover details. The headings are an example, since CLAUDE.md has no required format.